Rules from outside your hosts can influence what the auto mode classifier permits in sessions on a Claude Code self-hosted runner. Anthropic's control plane can attach them to a session, and they may include rules from your organization's admin. Rules that block an action, except when the user explicitly requested it or an exception covers it, are in the `soft_deny` list. Those exceptions are in the `allow` list. Entries that can either loosen or tighten the classifier are in the `environment` list. Self-hosted environments are a public beta feature of Team and Enterprise plans.